**Q: When the S&P Global tear-sheet skill builds the Word document, does it just use the numbers Claude pulled earlier in the chat?**

No. The tear-sheet skill, part of the S&P Global partner-built plugin in the GitHub repository anthropics/financial-services, has an Intermediate File Rule that forbids this. Everything retrieved from the S&P Global MCP tools must first be saved to structured intermediate files, and only then is the document generated. The skill states that these files, "not conversation context", are "the single source of truth for every number in the document." So when the skill reaches its DOCX formatting step, it directs Claude to read revenue, market cap, multiples and every other figure back from the files in `/tmp/tear-sheet/` instead of recalling them from earlier turns.